**A coworker told me temperature sets how long Claude's replies are. Is that what it does?**

Your coworker is mistaken. The temperature parameter controls the randomness of Claude's output generation, according to the evaluation set of the Claude Cookbook guide "Retrieval augmented generation" (July 2, 2024), which drew on the Claude documentation of that time. Response length is capped by a different parameter, `max_tokens`; the same evaluation set notes that setting it to 1 limits a response to a single token. In the guide's recorded run, the Claude 3.5 Sonnet judge treated randomness control as the key concept that an answer about temperature had to contain.